`Read(~/.zshrc)` is a Claude Code permission rule that names a file read of the user's `.zshrc`. Listed in the `allow` array under `permissions` in `settings.json`, it pre-approves that read, so Claude Code can read the file without asking first. A developer's personal file, `~/.claude/settings.json`, is where this example goes.

```json
{
  "permissions": {
    "allow": [
      "Read(~/.zshrc)"
    ]
  }
}
```